Moving a self-hosted Claude Managed Agents server from `store.backend: memory` to `store.backend: postgres` changes how it gets its server API key. In memory mode, an operator who configured no key can find one in a file: the server creates the key, saves it there, and logs the path. PostgreSQL mode expects the operator to provide the key, unless `auth.refuse_server_api_key` is set to `true`. The value belongs to `server.api_key`, which has no default and is passed through `CMA_SERVER__API_KEY`.